**Gating on the incident management system**

The incident management system is the gate for a temporary spend cap raise in Claude Enterprise. Before your tooling calls the Spend Limits API to lift a responder's cap, it should confirm the need against that system. One workable rule is to require a live incident ID and to check that the member is assigned to that incident. The same system later signals the rollback by marking the incident closed.